**Q: I assumed a plain type assertion on `http.DefaultTransport` was safe in the Anthropic Go SDK, since it comes from Go's own `net/http`. Isn't it?**

It isn't, because callers can replace `http.DefaultTransport`, so the SDK doesn't control its concrete type. The review rules in the anthropic-sdk-go `REVIEW.md` use it as their example when they flag a single-value type assertion, written `x.(T)`, on an interface value whose concrete type the SDK doesn't control. Such an assertion is reported as Important. The rules say to use the `, ok` form of the assertion instead.